Every night, a property listings site runs thousands of agent-written descriptions through a pipeline that pulls out bedroom count, floor area and rent. Downstream code breaks when the output contains extra fields or unrequested corrections. The engineer wants a model that does what the prompt says and nothing more.

Claude Sonnet 5 suits this job because it follows instructions literally, and the benefit of that literalism is precision. It generally performs better in API use cases built on carefully tuned prompts, in structured extraction, and in pipelines where behavior has to be predictable. The trade-off falls on the prompt writer: Claude Sonnet 5 does not infer unstated requests or generalize an instruction from one item to the next, particularly at lower effort levels. The engineer should therefore list each field to extract and say that the rules cover every listing in the input.